Before a StockPilot workshop solution is committed, the attendee should see what is being submitted. Claude compares the starter agent with `main` and gives a short tour of the dropped tools, the enabled skills and the subagent approach that was wired in.

```bash
git diff main -- agent-decomposition/agents/starter/agent.py
```

If nothing prints, the starter file is unedited, so Claude asks whether the work was done in another file. This review is prescribed by the `submit-solution` skill in anthropics/cwc-workshops.